Out of habit, a developer building a code-review bot for a school timetabling product typed `events.send` and passed a plain string. Neither part matches the Ruby SDK. In Claude Managed Agents, user input reaches a session as an event, and the method is `send_`, whose trailing underscore avoids shadowing Ruby's `Kernel#send`.

```ruby
client.beta.sessions.events.send_(
  session.id,
  events: [{
    type: "user.message",
    content: [{type: "text", text: "Review the auth module"}]
  }]
)
```

The session ID is the first argument. `events:` is an array even when there is only one event, and a message from the user has the type `user.message`. Its `content` is also an array, made of blocks, so the request text goes into a block of type `text`. The bot should open the session's stream before this call, because the stream only delivers events that occur after it opens.